**Timeline: Anthropic's legal industry release and what surrounded it**

**February.** At Anthropic's Briefing: Enterprise Agents event, Thomson Reuters showcased CoCounsel rebuilt on the Claude Agent SDK.

**Before release day.** Early contributors, including Box, Legal Quants, Lawve AI, and Thomson Reuters, had already shipped skills, plugins, and style conventions of their own. Anthropic describes the plugin and skill ecosystem as open protocols, and it notes that no single set of plugins can cover every practice.

**Release day.** Anthropic published "Claude for the legal industry," with updates built on Claude Opus 4.7, then its most capable publicly available model for legal reasoning and long-document work by its own description.

- A new connector linked Claude to CoCounsel Legal, so the Thomson Reuters integration now ran both ways. Anthropic said Harvey, Solve Intelligence, and others were doing the same.
- Twelve role-based plugins were released for download from the Legal Marketplace: Commercial Legal, Corporate Legal, Employment Legal, Privacy Legal, Product Legal, Regulatory Legal, AI Governance Legal, IP Legal, Litigation Legal, Law Student, Legal Clinic, and Legal Builder Hub.
- The connectors and plugins were released as open source in Claude Cowork, and enterprise admins can enable them in workspace settings.

**Continuing work.** Any partner can submit connectors and skills through the Directory, while builders can browse community-maintained skills via Legal Quants and Lawvable. Anthropic also said it is working with the Free Law Project, the Justice Technology Association, and other legal aid and public service groups, citing a widening gap in access to legal services for people and small businesses. Legal aid clinics, public defenders, and nonprofit legal services organizations that qualify can receive significantly discounted pricing through Claude for Nonprofits.